The owner of a small electronics workshop, Priya, is deciding whether her staff may work with the company's stock records through Claude. Her warehouse assistant has narrower access than her purchasing lead, and she worries that a chat window might bypass those limits or that someone might wipe out a record by mistake.

The workshop runs on Katana Cloud Inventory, inventory management software for product businesses, and its listing in the Claude marketplace speaks to both worries. It calls the integration "Permission-aware": each user only sees and changes what their Katana permissions allow. By that description, the access Priya has already set in Katana governs both viewing and editing, person by person. The listing also states, "Records can't be deleted." Staff can change what they are permitted to change, but deletion is not available.